**Q: What's Rumi, and how does Claude come into it?**

Rumi is a coaching tool for teachers. In a testimonial on Anthropic's Claude for Nonprofits page, its makers say they built it with Claude "so every teacher can have a coach in their pocket." By their account, turning a national curriculum into a year of daily lessons used to take expert teams years, and their agents now do it in a week, then coach teachers daily in their own language. They report that 95% of teachers rate the lesson plans as useful and that they support 16,000 teachers and 418,000 learners across 6 countries. They add that Rumi is open source so others can use it too.